Samuel's finance dashboard needs Claude Code's usage numbers and nothing else, while his colleague Ada wants only the event stream for her log search tool. Each has a local collector that accepts OTLP, the OpenTelemetry export protocol, over gRPC.

Claude Code's two exporters are both optional, so each person enables only one. Samuel exports metrics only by setting these variables before running `claude`:

```bash
export CLAUDE_CODE_ENABLE_TELEMETRY=1
export OTEL_METRICS_EXPORTER=otlp
export OTEL_EXPORTER_OTLP_PROTOCOL=grpc
export OTEL_EXPORTER_OTLP_ENDPOINT=http://localhost:4317
```

Ada exports events and logs only, with one line swapped:

```bash
export CLAUDE_CODE_ENABLE_TELEMETRY=1
export OTEL_LOGS_EXPORTER=otlp
export OTEL_EXPORTER_OTLP_PROTOCOL=grpc
export OTEL_EXPORTER_OTLP_ENDPOINT=http://localhost:4317
```

The protocol and endpoint are identical; `OTEL_LOGS_EXPORTER=otlp` takes the place of `OTEL_METRICS_EXPORTER=otlp`.